A cooking instructor has filmed a short lesson on folding dumplings and wants the spoken instructions visible on screen, inside the picture itself, so that he has one video file to share instead of a video plus a separate caption file. The clip is stored in his MegaScenes library.

The Transcription & Subtitles plugin in the Claude marketplace offers this. Its listing says that, besides turning speech from a MegaScenes audio or video file into text and timestamped SRT subtitles (a file format that pairs caption lines with their times), it can also save a copy of the video with the subtitles drawn in. That subtitled version is a copy, and the plugin saves it back to the user's MegaScenes library, which is where the instructor will find his captioned dumpling lesson.